**The `reviewers` tool in a Claude Approvals classifier**

With `reviewers` under `tools` in `def.yml`, a classifier run can add up to 8 reviewers and remove the ones it added. The prompt should say whom to add, by login, and name people who have write access. Where a rule that applies reads the classifier's answer, the **Claude Approvals** check can wait for those reviewers' approval on top of `seats`, the number of people the verdict requires. With a policy file in a subdirectory, list the classifier only under `advisory`, where it decides nothing. Claude Approvals is in public beta on Team and Enterprise plans.

```yaml
tools: [reviewers]
```